Payroll gets prepared but not submitted, and nothing gets filed for the owner: those final actions remain with the person running the business. The same owner also decides which tools are connected and how frequently approval is requested. Claude's role is drafting and preparation. Anthropic sets out this split of responsibilities for Claude for small business.